**Our Claude API key runs out soon and the project got extended. I assumed there'd be a renew or extend option in its settings. Am I missing it?**

You aren't missing it. How long a Developer API key lasts is decided once, by the **Expires** value chosen in the Claude Console's **Create key** dialog, and that value can't be changed after the key exists.

To keep calling Claude beyond that date with a key, create another one at `platform.claude.com/keys/api-keys` and give it an **Expires** value that fits the longer schedule. Copy it when it appears, because the Console displays the full key a single time, and put the new value in `ANTHROPIC_API_KEY`, which the SDK and the CLI read.